**Sizing Notes: Will the Input Fit, and at What Price?**

Suppose a pipeline pulls structured fields out of log bundles of very different lengths. Extraction at volume is the kind of job that Claude Haiku 5.5 is meant for, along with routing, classification and sub-agent tasks. It is the current Haiku, fast and low in cost. Two separate thresholds govern each bundle.

The first is capacity.

| Model | Context window | Max output |
|---|---|---|
| Claude Haiku 4.5 (previous generation, still served) | 200K | 64K |
| Claude Haiku 5.5 | 1M | 128K |
| Claude Sonnet 4.6 (previous generation) | 1M | 128K |

A 300K-token prompt is too large for Claude Haiku 4.5 but fits the other two. Length alone is therefore no reason to pick Claude Sonnet 4.6, whose recommended thinking mode is adaptive thinking, over Claude Haiku 5.5.

The second threshold is price, and it arrives well before the window fills. Claude Haiku 5.5 bills $0.10 / $0.50 per MTok (million tokens) while the prompt is 100K tokens or fewer, and $0.50 / $2.50 once it is longer. The 300K prompt lands in the higher tier.

Old token counts can hide which tier applies, because the newer tokenizer in Claude Haiku 5.5 counts identical text as about 30% more tokens. A bundle recorded earlier at 80K comes to roughly 104K and crosses the line.

Live limits are available from the Models API. With a Python SDK `client`:

```python
for m in client.models.list():
    print(m.id, m.max_input_tokens, m.max_tokens)
```

`max_input_tokens` is the context window, and `max_tokens` is the maximum output.